**`environment_staging.yaml` matches, `staging-environment.yaml` does not**

`environment_staging.yaml` is recognized by name when the Anthropic CLI's `ant apply` (2.18.0 or later) walks a directory of Claude Managed Agents files, because the resource kind leads the filename. `agent.md` matches for the same reason. In `staging-environment.yaml` the kind comes second, so the name is not recognized. Vaults are excluded from filename matching altogether: a vault file must sit directly in `vaults/`, or declare `type: vault` if it lives anywhere else.